`github` and `git` are the two git-based source types in `strictKnownMarketplaces`, Claude Code's managed allowlist of plugin marketplaces. A `github` entry must have `repo`, and a `git` entry must have `url`. Both accept two optional fields: `ref`, which is a branch, tag, or commit SHA, and `path`, which is the marketplace file's path in the repository. This entry uses all of the `github` fields:

```json
{ "source": "github", "repo": "acme-corp/plugins", "ref": "main", "path": ".claude-plugin/marketplace.json" }
```